**Q: A friend mentioned a Claude Academy lesson about humans staying in charge when they work with AI. Which course has it, and what is it about?**

Your friend means "Being the human in the loop," which is Lesson 5 of the Claude Academy course AI Fluency for Students. The lesson has two themes. The first is what it means to be "the human in the loop" in AI interactions, which the course defines as the decision-maker who steers those interactions with judgment, creativity and ethics. The second is how to develop a personal commitment to responsible AI use. The lesson includes a video and an exercise that helps you write a practical policy for your own AI use.